**Context window use that input tokens don't show in async tool requests**

A Claude API request can spend a little of the context window on text that isn't part of its input token count. One such case is a brief system prompt paragraph that the API supplies by itself. It might appear whenever the request's `tools` array declares the wait tool, the entry named `wait` that lets Claude pause for the results of async tools on models that support them. The addition is possible but not guaranteed, and it differs from the text added to running and late results, which does count as input tokens.